Samir, a contractor, has wrapped up a project and no longer needs Claude linked to the Slack workspace he used for it. He wants to review everything he has hooked up and remove that link.

Those links are connectors in the Claude Desktop app: MCP servers with a graphical setup flow that let Claude work with external tools directly. To manage or disconnect them, Samir clicks **Customize** or **Plugins** in the sidebar and opens the **Connectors** tab. If he doesn't see a **Connectors** tab, his connectors are in the **Your plugins** section instead. He can also ask Claude, inside a Code session, which connectors are configured there.